**Claude can't confirm what it can't see from the Slack channel**

Suppose a team tells Claude in Slack that a job is "Done when CI is green", but the channel has no connection giving Claude access to CI. Claude has no way to see the check pass, so it can't close the thread on its own. The fix is to rewrite the task so that you close it yourself, for instance by approving what Claude prepared. The Claude Tag rule behind this is that an end condition has to be observable by Claude.